**Change request: Production workspace with our own AWS KMS key**

**Summary.** Create a workspace named Production, give one developer access, and attach a customer-managed encryption key (CMEK). The work uses the Admin API through the Python SDK's `client.beta.organization` accessor, where a CMEK is an external key.

**Step 1: workspace and first member.** The create call returns an object, and its `id` feeds the membership call along with the developer's user ID and a workspace role.

```python
ws = client.beta.organization.workspaces.create(name="Production")
client.beta.organization.workspaces.members.add(
    ws.id, user_id="user_...", workspace_role="workspace_developer"
)
```

**Step 2: register the key.** Three arguments are supplied: a `display_name`, a `geo`, and a `provider_config` that states the provider type and the KMS ARN.

```python
key = client.beta.organization.external_keys.create(
    display_name="prod-key", geo="us",
    provider_config={"type": "aws", "kms_arn": "arn:aws:kms:..."},
)
```

**Step 3: validate.** This comes after registration, since it takes the new key's ID, and before the key touches any workspace.

```python
client.beta.organization.external_keys.validate(key.id)
```

**Step 4: attach.** Attachment is expressed as a change to the workspace.

```python
client.beta.organization.workspaces.update(ws.id, external_key_id=key.id)
```

**Inputs needed from the requester.** The developer's `user_...` ID and the full ARN of the KMS key.

**Applicability.** Using an AWS KMS key and running on Claude Platform on AWS are separate matters. Steps 2 through 4 are written for an organization that is not on Claude Platform on AWS. On that platform the client differs and step 3 does not exist, so a request from such an organization needs its own plan.